**Briefing for an administrator about to edit the conversation retention setting**

Editing the custom conversation retention period in claude.ai, on the Data and privacy page under **Organization settings**, also changes what the Compliance API returns for local sessions. These are the sessions that Claude Enterprise users run on their machines in products such as Cowork and Claude Code.

**The starting point.** With no finite custom period, captured content is stored for 6 years from capture. A finite period set by the organization that ran the session replaces that default in either direction, shorter or longer.

**Which setting counts.** A period for chats or for all data governs local sessions. A period for projects or artifacts has no effect on them.

**The HIPAA readiness exception.** Where HIPAA readiness is enabled, the 6-year default never applies. Content is stored for 30 days from capture, and a custom period takes over only when it is shorter than that.

**What is measured.** The clock runs per call, not per conversation. Anthropic captures a local session as the sequence of Claude API calls (inference calls) that the client makes, and each call expires on its own schedule. Sessions carry `updated_at` but no `status`, since there is no server-side lifecycle status and retention governs visibility.

**What saving a new value does.**

- Activity older than the new period stops appearing in the endpoints as soon as the setting changes.
- Each message keeps the storage period in force when it was captured.
- A later increase does not recover anything that has already expired.

In an organization without HIPAA readiness, a message captured under a 90-day period is stored for 90 days. Extending the period on day 120 does not bring it back.